The MCP tool helper in the Anthropic SDKs converts Model Context Protocol (MCP) tools to Claude API tools. Its output is for the SDK's tool runner, which handles tool execution automatically. The names differ by language:

| Language | Helper | Tool runner |
| --- | --- | --- |
| Python | `async_mcp_tool(tool, mcp_client)` | `client.beta.messages.tool_runner()` |
| TypeScript | `mcpTools(tools, mcpClient)` | `client.beta.messages.toolRunner()` |
| C# | `BetaMcp.ListToolsAsync(mcpClient)` | `client.Beta.Messages.ToolRunner()` |
| Go | `mcp.NewBetaTools(tools, session)` | `client.Beta.Messages.NewToolRunner()` |
| Java | `BetaMcp.mcpTools(tools, mcpClient)` | `client.beta().messages().toolRunner()` |
| PHP | `BetaMcp::tools($tools, $mcp)` | `$client->beta->messages->toolRunner()` |

Ruby's helper is `Anthropic::Mcp.tools(tools, mcp_client)`.